The Claude API's beta Archive Federation Rule endpoint can be called from curl as a POST with an empty body:

```bash
curl https://api.anthropic.com/v1/organizations/federation_rules/$FEDERATION_RULE_ID/archive \
    -X POST \
    -H 'Content-Length: 0' \
    -H 'anthropic-version: 2026-10-21' \
    -H "Authorization: Bearer $ANTHROPIC_API_KEY"
```

`$FEDERATION_RULE_ID` holds the ID of the workload identity federation rule to archive. Despite the variable name `$ANTHROPIC_API_KEY`, the Bearer value has to be an OAuth access token with the `org:admin` scope, since Admin API keys are not accepted here.